**From render order to invalidation: how far a change reaches in the Claude API prompt cache**

The parts of a Claude API request are rendered as `tools`, then `system`, then `messages`, and prompt caching matches that rendered prefix. The API keeps a cache tier for each part. A change invalidates the tier it belongs to and every tier below, while those above stay readable. The useful question about any edit is therefore how high it reaches.

At the top sit the changes that leave nothing behind. Adding, removing or reordering the top-level tool definitions discards all three tiers, and so does switching the model. These two are the only changes that force a full rebuild on every Claude model.

One level down, the tools cache is kept while the system and messages caches are lost. Editing the system prompt's content does this. So do three settings that are not system prompt text at all: a different `speed`, toggling web search, and toggling citations.

The lowest level touches only the messages cache. Changes to `tool_choice`, to images or to message content belong here, and the tools and system caches both survive them.

Consider a travel assistant with many tool definitions and a long policy prompt. Setting `tool_choice` differently on one request keeps the cached tools and policy, and only the messages tier is lost. Turning citations on for that request keeps the tools but loses the policy prompt's cache and the conversation's. Sorting the tool list in a new order loses everything, even though no tool's definition was edited.